**Allowed workspace folders**, once configured in Claude for Government, controls where Claude Desktop starts a Code session on every operating system: the session opens only in a folder the setting permits. Claude's file reading and editing tools then refuse files outside the permitted folders. Two exceptions remain, namely files that Claude Code keeps for the session and reads of plugin files.